`print_context_management_info()` displays context clearing statistics in the Claude Cookbook notebook on memory and context management. The Python helper lives in `demo_helpers.py`, and its output includes the tokens saved and the tool uses cleared. Those numbers relate to context editing, the Claude capability that automatically manages context, for example by clearing old tool results when the context grows large. The printout helps you visualize when that clearing triggers.

```python
from memory_demo.demo_helpers import print_context_management_info
```